To control which sites Claude may pull content from when it uses web fetch, a developer filters by domain. Confining fetches to a chosen list is the job of `allowed_domains`, while ruling out particular domains is the job of `blocked_domains`; one tool definition uses one or the other, never both. In the Messages API the field sits in the web fetch tool definition, and in Claude Managed Agents it is set on the agent toolset's `web_fetch` entry.

```json
{
  "type": "web_fetch_20250910",
  "name": "web_fetch",
  "blocked_domains": ["private.example.com"]
}
```